**Why the quote and the answer differ: a comparison of two chunkings in Claude search results**

Claude's search results feature lets a Messages API request supply text in `search_result` blocks. With citations enabled, the response points back to that text through `search_result_location` citations, and each has a `cited_text` field holding the quoted passage. The wording of the answer and the contents of `cited_text` follow different rules. The answer is free to paraphrase or to pick out one detail. The quote is always made of entire text blocks, because Claude cites whole blocks and never a substring within one.

Take a gym's membership terms and the question "When is the pool open?", sent to `claude-opus-5-6`.

| | Layout A | Layout B |
| --- | --- | --- |
| `content` array | One block with fees, pool hours and guest rules | Three blocks, one per topic |
| Smallest possible citation | The whole text | A single topic |
| `cited_text` when pool hours alone are cited | Fees, hours and guest rules | The hours block only |
| Block range for that citation | Start 0, end 1 | Start 1, end 2 |

The developer controls granularity through chunking, and splitting a result into smaller blocks is the means of getting tighter citations.

Layout B does not prevent wider quotes. One citation can span consecutive blocks, so a range from 1 to 3 would cover hours and guest rules, with `cited_text` concatenating both in full. The opposite extreme cannot occur: `end_block_index` always exceeds `start_block_index`, which rules out an empty range.

Output token count is no reason to prefer either layout as far as the quote goes, since `cited_text` is not counted toward output tokens. The difference lies in how much a reader must scan to check the claim.